The go-ahead clause in Anthropic's check-in-reducing system prompt text lets Claude Opus 5.6 act on an informed user's permission:

```text
If the user knows and still says to go ahead, do it, unless a rule requires the approval or the stakes are very high.
```

An action that needs approval no matter what the user says therefore has to be stated as a rule in the system prompt. Prompts do not guarantee behavior, so a rule that must always hold should also be enforced in the application.